Because `deployments` sorts before `environments`, a developer on a subtitle-editing tool fears that the deployment will be created before the environment it needs. He is about to put numbers in front of the folder names and paste IDs in by hand.

Neither step is needed with the `ant apply` CLI command (version 1.30.0 or later). Wherever the Claude API expects another resource's ID, a file can give the relative path to that resource's file instead. In a deployment's frontmatter under `deployments/`, that looks like this:

```yaml
agent: ../agents/reviewer.md
environment_id: ../environments/cloud.yaml
```

`ant apply` creates the resources in dependency order and fills in the real IDs, so `ant apply .` handles the whole directory. One case has a higher requirement: a path under `multiagent.subagents.predefined_agents` or `multiagent.workflows.predefined_agents` needs CLI version 1.40.0 or later.